**Two habits to drop when renewing a billing token**

Keeping one long-lived refresh token and repeating the scope on renewal both break on a Claude Platform OAuth (beta) `billing:attribution` connection. A refresh token is good for a single use, so the app saves the replacement from each response. The `scope` parameter has to be left out entirely. What remains is a request to `https://auth.claude.com/v1/oauth/token` with client authentication, the latest `refresh_token`, and the `refresh_token` grant selected through `grant_type`.